**Test after each change**

"Test after each change" is one of the best practices for writing a custom skill for Claude, a folder with a `SKILL.md` file of instructions that Claude loads when a task matches its description. The practice means running the skill on a real request every time you make a significant edit, so that each change is tried as it is made.